A legislative aide is preparing a briefing for a committee hearing. Court opinions are only part of what he needs, since the briefing must also point to the enacted laws and agency rules on the topic. He asks whether a legal research plugin for Claude reaches beyond cases.

Descrybe Legal Engine does. This Claude marketplace plugin includes the Descrybe Connector, which gives Claude access to legal research tools for U.S. primary law. Alongside case searches by legal concept or exact wording, the connector can search statutes and regulations. One of the tools named on its listing is `search_laws_and_rules`.

The aide can therefore ask Claude to search statutes and regulations for his topic and then ask for a case search through the same connector.